To have weak bug fixes returned to the agent for another try, a Managed Agents session can be started with a rubric that a grader checks. For the Sentry autofix quickstart, the proposed rubric asks that the diff stay limited to what the root cause requires, that the entire test suite pass once the fix is in, and that the newly written test fail beforehand. The kickoff event changes from `user.message` to `user.define_outcome`. The quickstart's CLAUDE.md, in anthropics/claude-quickstarts, calls this optional extension Outcomes.